**The `<hook name> hook failed` notice in Claude Code**

`<hook name> hook failed` is a notice that Claude Code prints in the session transcript when a plugin's hook, a command the plugin runs on an event, loads but fails while running. The hook's stderr appears under the notice, and that text says what went wrong. Stderr can also follow the words `hook error: Failed with non-blocking status code:`. A few errors have their own fixes, such as `/bin/sh: node: command not found`. For any other error, turn on debug logging to capture the full stderr.